While planning new fields for a property management firm's CRM, an office manager asks the developer what kinds of fields can be made. The API reference of the HubSpot plugin in anthropics/claude-tag-plugins answers with two fixed sets of values, because a HubSpot CRM property definition carries both a `type` and a `fieldType`.

The `type` is one of seven values: `string`, `number`, `date`, `datetime`, `enumeration`, `bool` or `phone_number`.

The `fieldType` is one of twelve: `text`, `textarea`, `number`, `date`, `select`, `radio`, `checkbox`, `booleancheckbox`, `file`, `html`, `phonenumber` or `calculation_equation`.

Both go in the body when a custom property is created with `POST /crm/v3/properties/{type}`. The spelling of the phone values deserves care, since the `type` is written `phone_number` with an underscore and the `fieldType` is written `phonenumber` without one.